To find out whether an AI tool is personal or closer to a teammate, check three things: whose name and sign-in it acts under (its own or yours), whether the team's goals carry over between conversations or it begins fresh every time, and whether it can read the team's writing in shared spaces or sees only pasted text. These checks make up the "Tool or teammate?" exercise in Claude Academy's course Building Effective Human-Agent Teams.